**Q: I have an older MacBook and a Windows machine at work. Which operating systems does Claude Code actually run on?**

Claude Code has a minimum version for each supported system. A Mac needs macOS 13.0 or later. Windows works from Windows 10 version 1809 onward, or Windows Server 2019 and newer. Three Linux distributions are listed: Ubuntu 20.04+, Debian 10+, and Alpine Linux 3.19+.

Compare both of your machines against those numbers. If the MacBook runs a macOS release older than 13.0, it is below the requirement for Claude Code. The same applies to the work PC if it runs a Windows 10 build earlier than 1809.